**Response shape of Deny Connector Request**

Deny Connector Request, the Claude API endpoint that denies the members waiting on one directory connector, answers a successful call with status 200 and an object whose `type` is `connector_request`. This example uses placeholder values:

```json
{
  "blocked": true,
  "connector_id": "connector_id",
  "created_at": "2019-12-27T18:11:19.117Z",
  "directory_connector": {
    "id": "id",
    "description": "description",
    "directory_url": "directory_url",
    "name": "name",
    "type": "directory_connector",
    "url": "url"
  },
  "latest_requested_at": "2019-12-27T18:11:19.117Z",
  "resolution_id": "resolution_id",
  "resolved_at": "2019-12-27T18:11:19.117Z",
  "resolved_by": {
    "email_address": "email_address",
    "name": "name",
    "type": "user_actor",
    "user_id": "user_id"
  },
  "status": "approved",
  "type": "connector_request"
}
```

The endpoint is in the beta Connectors API, available to Claude Enterprise organizations only, not Claude Platform (Claude Console) organizations or those with HIPAA readiness enabled.